Mismatch 2 in Phase 6 of the Optimization Function Selection reference (scientific-problem-selection skill, Anthropic's bio-research plugin) is technology evaluated as basic science. The scientist is building a tool, yet reviewers ask "How much did we learn about biology?" They are using basic science metrics on a technology project. The advice is to frame the work explicitly as technology development and lead with: "This enables experiments that are currently impossible, which [X] labs need for [Y] applications."